**Worked example: asking Sana from Workday for an onboard card**

Suppose a worker is using Claude with Sana from Workday, a plugin from the Claude marketplace. The worker types, "Show me my Workday onboard card." The descriptions of the plugin's skills, its named sets of instructions, indicate how the request is meant to be handled.

**Checking the trigger.** The `workday-onboard` skill builds the personal Workday onboard card. It is to be invoked in only two cases: the user runs `workday-onboard`, or the user asks for their Workday onboard card. This worker asked for the card, so the second case is met.

**Collecting the details.** The skill calls for one agent query. That single query covers details of the signed-in worker, including name and job title. According to the plugin's listing, Sana uses only Workday information the person is allowed to see, and the same permissions apply to this answer as to any other.

**Rendering the card.** A card is a visual artifact, which brings in a second skill. The `using-workday-design` skill holds the shared look-and-feel for rendering Workday data as a page. Its description says to load it whenever a Sana skill produces a visual artifact, and it names a snapshot page, a card, and a chart as the kinds it means.

**A request that does not qualify.** Had the worker only asked a general HR question, neither trigger for `workday-onboard` would have been met, and the skill should not be invoked.